One successful reply from a Claude model on Bedrock does not prove that its AWS Marketplace subscription went through. AWS finishes subscribing in the background, and the process can fail afterward, as happens when an account lacks a valid AWS Marketplace payment method. A follow-up prompt after 15 minutes settles it. For the Claude Office add-in, the admin runs both prompts in the Bedrock console playground against every model users should be able to choose: Claude 4.5+ in general, and Opus 4.7+ or Sonnet 5 for Outlook. The procedure comes from the `claude-for-msft-365-install` setup guide.